**Q: When I review test outputs with skill-creator and leave a comment box blank, that counts as "this one is fine", right?**

Yes. Anthropic's skill-creator skill, from the claude-plugins-official repository, treats an empty `feedback` string in `feedback.json` (the file where review comments are saved) as meaning you thought that output was fine. A blank review looks like this:

```json
{"run_id": "eval-1-with_skill", "feedback": "", "timestamp": "..."}
```

The skill directs Claude to focus its improvements on the test cases where you had specific complaints. A comment like "the chart is missing axis labels" is the kind that draws attention in the next revision. If an output has a problem you want fixed, write it down, because a blank box signals approval.